**payroll-prep: lunch breaks on uploaded timesheets**

The payroll-prep skill in Anthropic's Small Business plugin warns that breaks can be deducted twice or not at all, since looking at an uploaded timesheet does not reveal whether lunch is already netted out. Rather than assuming the hours are gross and subtracting 30 minutes a day, Claude is told to ask once: "Does this sheet already take out lunch, or should I?" It then applies the answer consistently and states in the run sheet, the payroll summary the owner reviews, which way it went. The skill notes that half an hour a day across five people for two weeks is 25 hours.